A cluster running NodeLocal DNSCache, or one that gives sandboxes a path to the internet over IPv6, deserves a test when self-hosted Claude Managed Agents on Kubernetes is upgraded from 0.16.0 or earlier. Access to node-level DNS or that IPv6 path prevents sandboxes from starting, so run the startup checks on your own and shut whichever route is open. This applies to deployments whose `egress.mode` is `gateway` or `closed`.